**`access_token` and `expires_in` in a Workload Identity Federation exchange**

`access_token` and `expires_in` are returned when a Workload Identity Federation token exchange succeeds. In this exchange, a workload such as a Kubernetes pod presents its signed identity token and receives a credential for the Claude API. The `access_token` is that credential, and its value starts with `sk-ant-oat01-`. The `expires_in` value gives the token's lifetime, expressed in seconds.